**Signing in a build server that stays up**

A game studio keeps one build server running all year. Tomasz, the release engineer, wants its nightly job to smoke-test each new runner image before the image reaches production, and he wonders whose login the job should use.

His setup is a Claude Code self-hosted environment, where cloud sessions run on a runner image the team builds and maintains (public beta on Team and Enterprise plans). The test script's `claude -p` calls need a claude.ai OAuth token. On a long-lived CI host, Tomasz gets one by signing in once, interactively, on the machine that executes the script:

```bash
claude auth login
```

He should sign in with a dedicated user account for automation. The login doesn't last forever: its refresh-token grant is capped at 30 days from the initial login, so he has to repeat the interactive login before the login's earliest end date.